**We already run a nightly `terraform plan` against our Anthropic resources. That covers drift, right?**

A scheduled `terraform plan` is half of the routine. Drift means changes made outside Terraform, and with the Anthropic Terraform provider you catch it by running two commands on the same schedule:

```bash
terraform plan
terraform plan -refresh-only
```

Add the second command to your nightly job. The refresh-only plan shows a federation rule that someone enabled in another workspace. It does so under one condition: no `terraform apply` has run since that change was made.